Moving from one version of a package to another raises two questions: which changes are breaking, and how to migrate. Information on both can be delivered to Claude under the name "component updates," which covers breaking changes and migration guidance between package versions. The product that provides it is Tseha, found in the Claude marketplace with the tagline "Your coding standards, live in Claude."